**How big a time commitment is the Claude Academy course for scientists, and do I get a badge at the end?**

AI Fluency for Scientists (beta) on Claude Academy has 40 lessons and takes about 3 hours in total. It is a structured program that teaches scientists how to approach their work in an AI-fluent way. There is no completion badge, so it won't give you that kind of marker for having finished. The course is currently labelled beta.